**Q: I can see how to pin one agent's region, but where does the workspace say which regions are permitted at all?**

That residency policy lives on the Admin API, in the workspace's `data_residency` block. The block holds two fields that matter for Claude Managed Agents:

- `allowed_inference_geos` is either a list of geos or the literal `"unrestricted"`. It determines what an agent's `inference_geo` pin can point at.
- `default_inference_geo` is the geography used for the model requests of agents that set no pin.

The workspace therefore sets the boundaries, and the agent chooses within them. The agent's choice is `inference_geo` in its `model` config, under the `managed-agents-2026-04-01` beta header, with `"global"` and `"us"` as accepted values.